Two Model Context Protocol (MCP) tool names that differ only in capitalization, such as `DATA_EXPORT_v2` and `data_export_v2`, do not count as the same name, so a tool has to be referred to with its exact letter case. The rule behind this is case sensitivity, specified for tool names in SEP-986 (created 2025-07-16, Final status). That proposal does not reflect later protocol changes, which appear in the current MCP specification and its changelog.